**Hosted on Azure and Hosted on Anthropic: where inference runs**

Hosted on Azure is a Microsoft Foundry hosting option under which Claude inference runs in an Anthropic-operated service on Azure infrastructure. The service is not inside your Azure tenant. Hosted on Anthropic, the other option, sends prompts and completions to Anthropic's own infrastructure for inference. Both are available when Claude Desktop on third-party (3P), the deployment mode that routes inference through a provider you configure, is pointed at Microsoft Foundry.